`api-key` is the HTTP header that authenticates the curl example of the Claude Messages API on Microsoft Foundry. Its value is the Foundry API key, read from the environment variable `ANTHROPIC_FOUNDRY_API_KEY`. The header travels with the POST request to `https://$ANTHROPIC_FOUNDRY_RESOURCE.services.ai.azure.com/anthropic/v1/messages`, where `$ANTHROPIC_FOUNDRY_RESOURCE` stands for the Foundry resource.

```bash
-H "api-key: $ANTHROPIC_FOUNDRY_API_KEY"
```